The general counsel of a manufacturer is closing a production line, and she asks what paperwork each affected worker must receive and whether advance warning is owed. In Anthropic's claude-for-legal repository, the employment-legal plugin's termination-review skill directs Claude to research two kinds of notice. The first is any jurisdiction-specific notice required at termination, with state unemployment notices, continuation-coverage notices beyond federal COBRA, and benefits continuation as examples. The second applies if the termination is part of a larger reduction, as hers is. Claude then researches mass-layoff and plant-closing notices under the federal WARN Act, plus any state counterpart (a "mini-WARN" law) or local ordinance that may apply. The skill warns that coverage thresholds and notice periods differ among these, and it requires primary-source citations verified as current.